To be prompted whenever a sandboxed Claude Code command contacts a new host, or whenever a command outside the Bash sandbox needs approval, work in Manual or `acceptEdits` permission mode, though certain settings such as `strictAllowlist` can reject the host earlier. To have both requests refused instead, with the not-yet-allowed host blocked and the unsandboxed command denied, the permission mode that behaves this way is `dontAsk`.